**Walkthrough: asking repeated questions over stored articles with the Anthropic Python SDK**

An internal tool has already pulled two policy articles from its database and will ask `claude-opus-5-6` many questions about them. Because the results are in hand and are processed together, they go directly into the user message as top-level `search_result` blocks, with no tool call. A `search_result` block is the Messages API content type for your own citable text.

```python
from anthropic import Anthropic

client = Anthropic()

results = [
    {
        "type": "search_result",
        "source": "https://docs.company.com/travel",
        "title": "Travel Policy",
        "content": [{"type": "text", "text": "..."}],
        "citations": {"enabled": True},
    },
    {
        "type": "search_result",
        "source": "https://docs.company.com/expenses",
        "title": "Expense Policy",
        "content": [{"type": "text", "text": "..."}],
        "citations": {"enabled": True},
        "cache_control": {"type": "ephemeral"},
    },
]

response = client.messages.create(
    model="claude-opus-5-6",
    max_tokens=1024,
    messages=[
        {
            "role": "user",
            "content": results
            + [{"type": "text", "text": "Which receipts do I need for a trip?"}],
        }
    ],
)
print(response)
```

The question is a `text` block beside the results. User messages permit that mix, and an image or document block could be added in the same way.

Both results state `"citations": {"enabled": True}`. Omitting it from both would leave citations off, which is the default. With it, the text blocks in the answer that rely on a result carry citation references.

`cache_control` is a field of the search result block, at the same level as `citations`. It caches content for reuse so that later requests cost less and return sooner. The `...` placeholders stand for the real article text, and caching depends on meeting prompt caching's minimum cacheable length and other requirements.

The two `source` values follow one URL pattern and point to permanent pages, and each `title` says what the article is about. Those values are what a citation reports back.